A Windows user who picks a PuTTY key as a connection's identity file in Claude Desktop can still sign in to an SSH remote session through the OpenSSH client, although `ssh` itself can't read the file. Starting with version 18.35363.0, the app supplies `ssh` with an OpenSSH-format copy of the key. It does so for identity files in the `.ppk` format, unless the file is one that holds the host on the app's built-in SSH client.